Letting Claude read back only what it needs from its tools was the point of a Claude Code beta dated November 12, 2026. Under this approach, Claude writes JavaScript, and that code makes the calls to the user's tools, including MCP tools. Anthropic released the capability as an experimental opt-in that may change or be removed in any release, with support for Claude Opus 5.5, Claude Sonnet 5.5, Claude Haiku 5.5, and Claude Fable 5.2. Its name is Code Mode.